**Rough number, please: how much does a prompt grow going from Claude Opus 4.6 to Claude Mythos 5.2?**

About 30 percent more tokens for identical input. That figure applies to Claude Fable 5, 5.1 and 5.2 and to Claude Mythos 5, 5.1 and 5.2 when set against models before Claude Opus 4.7, such as Claude Opus 4.6. The cause is the tokenizer, which turns text into tokens: these six models use the one introduced with Claude Opus 4.7.

Treat 30 percent as a ballpark, since the real increase depends on what the prompt contains. For your own figure, send the same request to the Claude token counting endpoint with each model ID and compare the `input_tokens` values.